`computer_20251124` is the earlier computer use tool on the Claude API, preceding the computer toolset. It needs the beta `computer-use-2025-11-24`. Its `tools` entry has `name: "computer"` together with `display_width_px` and `display_height_px`, and the action Claude wants performed appears in `input.action` of the call. The tool continues to work on the models and platforms that offer it.